Python SDK 1.0.0 is the release from which the Claude tool runner (beta), the helper that automates tool calling, no longer has its client-side compaction option. The option is likewise gone from the TypeScript and Ruby releases that send API version `2026-10-21`. Compaction itself remains supported. One route is server-side, with the beta `compact-2026-01-12` and a `compact_20260112` edit in `context_management`. The other is on demand, through `compact_before_next_turn()` (`anthropic` 1.7.0 and later) or `compactBeforeNextTurn()` (`@anthropic-ai/sdk` 0.127.0 and later) with the beta `compact-2026-09-04`.